Whether a second agent should take part in forecasting, and in what way, is a choice that Anthropic's StockPilot workshop leaves to each participant. The question comes up after they run task F2 and trace where the confidence number disappears. On the workshop's suggested path, they first turn on the `forecasting` skill and remove the `forecast_demand` tool, make the second-agent decision, and check their work with `--task F2,R7`. That sequence is Cycle 3, the last of the 30-minute build.